Ruben edited and redeployed the JSON description of his remote MCP server, yet the MCP Inspector web client still shows the old version number. He has been waiting for the screen to update by itself.

It will not check on its own. The Inspector (2.21.0 and later) keeps a Server Card, the static document describing a remote server, in an in-memory cache for the card's `max-age`, and it never polls. When it revalidates, it sends `If-None-Match`.

Ruben should open **Connection Info** on his Streamable HTTP or SSE connection, go to the **Server Card** section, and press **Refresh**, which revalidates the card. To confirm that his edit arrived, he can choose **Card JSON**, which opens the raw card.